A plant controller asks why a single wrong letter on a drawing should hold up an entire sourcing round when nobody has complained about anything. The `supplier-quote-request` skill in the Claude for Manufacturing plugin gives a direct reason: sending a supplier the wrong revision is "the classic and expensive error this skill exists to prevent."

According to the skill, the cost comes from the delay, since nothing goes wrong for months. The supplier quotes the drawing it was sent, wins the business, tools up and ships. The parts are correct against the print in the supplier's hand and wrong against the print in the buyer's. The plant finds out at first article if it is lucky, and at the customer if it is not. That is why the skill tells Claude to stop when the document library and the ERP item master disagree on revision.